In the example entry from a Claude Tag Bundle's list of allowed and blocked hosts, the value `allow` is not a bare string on the entry. It sits inside an object, `{"type": "allow"}`, stored under `action`. The `hosts`, `methods`, `path_patterns`, `ports` and `condition` fields are grouped in a second object named `match`. Both objects belong to a Bundle Domain as returned by List Bundle Domains, a beta endpoint of the Claude API.